**`./scripts/{bootstrap,format,lint,test}` in anthropic-sdk-python**

`./scripts/{bootstrap,format,lint,test}` are the entry points for building, testing and linting anthropic-sdk-python. The repository's CLAUDE.md says always to use them to format, lint and run the tests, and to pass pytest arguments through `./scripts/test`. The scripts run through `uv`, but a contributor calls `uv` directly only to add a dependency or to run an ad hoc script, never to format, lint or test.